Test output never travels in the reply to `wait`. When a run finishes during a wait, Anthropic's Python loop for async tools (Claude Messages API) sends two blocks in one `user` message: a short status text for the wait, then the output, addressed to the slow call. The other status texts are "No news. The wait ended after N seconds." and "No call is running." Each block finds its call through `tool_use_id`:

```json
[
  {"type": "tool_result", "tool_use_id": "<wait call id>", "content": "A result arrived."},
  {"type": "tool_result", "tool_use_id": "<run_tests call id>", "content": "Output of the tests of api:\n227 passed, 1 failed (test_login)"}
]
```